A product manager at a tutoring company is drafting a feature list and needs to know what Zoom's built-in AI produces before she promises anything to the engineering team. Does it only write summaries, or does it also capture what was said?

The AI Companion Integration guide in the Zoom plugin, part of the partner-built folder of Anthropic's `knowledge-work-plugins` repository, gives an overview. According to the guide, Zoom AI Companion provides AI-powered features including auto-generated meeting summaries, meeting transcripts, real-time transcription, smart recording highlights and conversation archives.

For her list, that means five named capabilities to weigh. Meeting transcripts and real-time transcription appear as separate items, and the guide treats them separately later too: transcripts come through Cloud Recording, while real-time transcripts come through the RTMS SDK.